**Q: My Claude Academy badge has my nickname on it, and I already posted the link in a few places. If I fix the name, do those links break?**

They keep working. Each Claude Academy completion badge has a public verification link, and renaming the badge leaves that link unchanged, so every place where you've shared it still points to a working page.

To make the change, go to the Your learning page in Academy, open the badge, and choose "Edit name". You can do this whenever you like, not only at the moment the badge is issued, and you can do it yourself.